"The new setup looks half a second quicker, so can we ship it?" writes a developer working on a hotel concierge chat powered by Claude. The evidence is a single eval pass from a laptop, compared with baseline timings that a colleague gathered on a server.

A latency difference found while hill-climbing on an eval counts only after it clears four noise rules:

- Interleave the configurations being timed instead of running them in separate blocks.
- Run three full passes for the configuration being kept, and three for the baseline it is compared with.
- Keep the measuring client and path fixed.
- Report a result as "can't tell" when that is what the measurements show.

The laptop-versus-server comparison fails the first three. The developer reruns both configurations from one client, interleaved, for three passes each, and reports whatever emerges, including an inconclusive outcome.